**Q: I mostly use Claude Code in the browser. A colleague said Atlassian Teamwork Graph CLI isn't the plugin I should install. Is she right?**

She is right. Atlassian Teamwork Graph CLI is described in its Claude marketplace listing as purpose-built for coding agents like Claude Code in the terminal or on the desktop. For anyone using Claude Code in the browser, the same listing gives a different instruction: install the Atlassian Rovo MCP plugin instead. The choice comes down to where you run Claude Code. Terminal and desktop users install Teamwork Graph CLI and run `/twg-setup`, while browser users like you are pointed to Atlassian Rovo MCP.